A plugin connects halfway through a session, the tool list grows, and the harness replays its history to Claude Mythos 5.2 on the Claude API. Preserved thinking binds earlier thinking blocks to the old tool set, so they no longer match. A product that would sooner answer with less reasoning than return a failure can make that trade: the request goes through, and the thinking after the edit is given up. The setting that selects this outcome is `prefix_mismatch_behavior` with the value `"drop_block"`.